**Tax Season Organizer: Gusto, Ramp and Expensify**

Beyond the ledger, Anthropic's `tax-season-organizer` skill (small-business plugin) can draw on Gusto for payroll actually run: wages, withholdings and contractor payments. Quarterly estimates then stop guessing at payroll figures, and 1099 prep can reconcile contractor payments against what Gusto already filed. If Gusto shows a 1099 was already issued for a payee, Claude is told to flag it instead of preparing it twice. Ramp and Expensify add card spend and expense detail for deductions, plus vendor payment detail that helps confirm the 1099 list is complete. Expensify's receipt filter finds expenses that will not survive substantiation.